**Briefing: Anthropic's webinar "Enterprise Transformation with Claude on AWS: Paths to Production"**

**What it is.** "Enterprise Transformation with Claude on AWS: Paths to Production" is an on-demand webinar from Anthropic about running Claude through Amazon Web Services (AWS). The event is pre-recorded, a rebroadcast of a 16 September session. The featured speakers are Jamal Arif, Member of Technical Staff at Anthropic, and Ayan Ray, Worldwide Tech Lead for Anthropic Partnership at AWS.

**Its premise.** Anthropic's description of the webinar opens with the statement "There's no single path to running Claude on AWS." Three things shape what a company builds: what its compliance team needs, what its engineers are already using, and how many people across the company need access.

**The paths it presents.** The webinar walks through four options:

1. Claude Platform on AWS
2. Claude on Amazon Bedrock
3. Claude Enterprise in AWS Marketplace
4. Claude Desktop on Amazon Bedrock

Anthropic uses a different verb for each kind of work. Teams "build on" the first two, "roll out" the third and "deploy" the fourth.

**What viewers are told they will learn.** The session covers which path fits which workload, and why, in Anthropic's words, "most enterprises end up running more than one." It shows what Claude Code looks like live on each of the four paths. The agenda also includes how real customers chose, what they were solving and what shipped.